The `model` object inside `agent`, in the example response of the Claude API's beta Get Session (Amazon Bedrock) endpoint, describes the model settings of a Managed Agents session's agent. It has four fields: `id` is `us.anthropic.claude-sonnet-5-5`, `effort` is an object with `type` set to `low`, `speed` is `standard`, and an `inference_geo` field is also present.

```json
"model": {
  "id": "us.anthropic.claude-sonnet-5-5",
  "effort": {
    "type": "low"
  },
  "inference_geo": "inference_geo",
  "speed": "standard"
}
```